Whenever the subtitle-cleanup tool at a small film distributor fails a test case, its developer is tempted to soften the case. The tool calls the Claude API, and the test cases form its eval, the scored suite that measures output quality. With both the app and the tests shifting, the scores are hard to compare.

Hill-climbing on an eval, the workflow behind `/claude-api hillclimb`, changes the app and holds the eval fixed. One iteration has four moves:

1. Run the eval.
2. Read the failures, in the actual transcripts.
3. Change something in the app's codebase.
4. Run the eval again.

For the subtitle tool, a case about dropped speaker labels stays exactly as written, and the developer edits the app code instead. The iterations repeat until the score stops moving or the budget runs out.